Whether the Claude API delivers to a registered OpenTelemetry destination depends on the destination being enabled or disabled. Callers are free to choose either state, but they are not the only ones who can change it: the API itself disables an enabled destination in some cases, which the OpenTelemetry export guide describes. The beta Telemetry Destinations endpoints represent this with the type `BetaTelemetryDestinationState`.